A developer tracking down a bug on a web page can have Claude look at the errors, network requests, and DOM state directly, so finding and debugging the issue happens without leaving the browser. Claude gets this information by reading browser console output. The capability is called console logs, and it is part of Claude in Chrome, the Google Chrome extension available on paid Claude plans.